A student building a class project sees scrambled images in his preview window and wants to confirm what format the meeting frames are really in before rewriting his display code.

For corrupted-looking frames from the Zoom Windows Meeting SDK, the Zoom plugin's raw video capture guide suggests a direct test: save the raw YUV data and play it with ffplay to verify the format. The SDK delivers video as YUV420 (I420), not RGB, so the saved file should follow that layout.

When writing the file, he should follow the guide's checklist for the same problem. Each frame takes `width * height * 1.5` bytes, the planes go in the order Y, U, V, and the U and V planes are each a quarter size rather than half. He then opens the saved file in ffplay and checks whether the picture looks right.